**Q: I figured the last `write` call in a Claude Managed Agents event log would always hold the finished file, so I just grab that one. Is that safe?**

Only if no `edit` call followed it. In the Managed Agents beta, tool calls show up as `agent.tool_use` events, and the two file tools carry different inputs. A `write` call holds the full file in `ev.input["content"]`. An `edit` call holds an `old_string` and `new_string` pair describing one change.

To rebuild the final version, take the `write` content and apply each later `edit` in order. In Python, for each event `ev` on that file:

```python
if ev.name == "write":
    content = ev.input["content"]
elif ev.name == "edit":
    content = content.replace(ev.input["old_string"], ev.input["new_string"], 1)
```